**Logging in once for Cowork web tasks**

A user logs in once, not in every session, when Claude needs a signed-in website for its work in Cowork. The reason, according to Anthropic, is that sign-ins are shared from one Cowork session to another. This behavior belongs to Cowork's built-in browser, the side-panel browser that lets Claude work on websites without borrowing the user's Chrome browser.